**Q: I wrote a cleanup step that strips last round's reminder from `messages` before adding the new one, so Claude doesn't read it twenty times. Good idea?**

Remove that step if the reminders are turn-scoped system messages (`role: "system"` with `clear_at: "next_user_message"`). Every earlier copy should stay exactly where it is. The model sees only the copies positioned after the last user message, and a user message holding only `tool_result` blocks counts as one. After twenty rounds the array may hold twenty copies, but those followed by a user message render nothing and cost no input tokens, so the reminder never piles up.

The loop only needs to append a fresh copy after the tool results. This Claude Messages API feature is in beta and requires the `mid-conversation-system-clear-at-2026-08-21` beta header.